# Lab exercise: turn a text prompt into an image question

**Setup.** You have the Anthropic Python SDK and a working text-only call to Claude's Messages API, in which the user turn is `{"role": "user", "content": "Hello, Claude"}`.

**Step 1. Replace the string with a list.** To combine a picture and a question, make `content` a list of blocks. The image block below uses the `url` source type, which takes a web address as it stands, so no download or base64 encoding code is needed.

```python
import anthropic

image_url = "https://platform.claude.com/docs/images/vision-example.jpg"

message = anthropic.Anthropic().messages.create(
    model="claude-opus-5-6",
    max_tokens=1024,
    messages=[{"role": "user", "content": [
        {"type": "image", "source": {"type": "url", "url": image_url}},
        {"type": "text", "text": "What is in the above image?"},
    ]}],
)
print(message)
```

**Step 2. Compare the reply with a text-only one.** The structure matches: an object of type `message`, with `role` set to `assistant` and a `text` block in `content`. In Anthropic's sample output for this picture, `claude-opus-5-6` described a flat-design sunset with mountains, birds and water.

**Step 3. Read `usage`.** That sample output lists 1030 `input_tokens` and 350 `output_tokens` for a single picture plus a short question. The sample output for the plain "Hello, Claude" request on the same model lists 12 input tokens. Note the figures that your own run reports.

**Step 4. Think about a program as the reader.** The sample description is prose with Markdown headings and bullets. If downstream code needs JSON that is certain to match a schema, which feature applies?

*Answer:* structured outputs, which give guaranteed, schema-validated JSON from Claude.